Mapping legal problems to model problems is done jointly at one legal AI company: former Big Law attorneys working as legal researchers share a whiteboard with AI researchers and engineers from the concept stage onward. The company is Harvey, a Claude Platform customer. Niko Grupen, its Head of Applied AI, called this embedding of domain experts into teams and processes Harvey's "secret sauce."